A U.S. K-12 school or district leader who wants educators and staff gathered in one place, managed centrally and covered by a single set of K-12 Terms, has had that option from Anthropic since August 28, 2026. Domain claiming, role-based access controls, and single sign-on are among the enterprise features included. This is the school and district offering of Claude for Teachers.